Reaching Claude through a cloud provider doesn't place an integration outside the rules on editing context before a thinking block, the encrypted record of Claude's reasoning. An Amazon Bedrock account, a Google Cloud Vertex AI project, and a Microsoft Foundry project are covered along with a Claude Platform organization. A Vertex AI project created on or after August 31, 2026 (00:00 UTC), for example, counts as a new account for Claude Sonnet 5.5, so modified earlier turns produce an error. These are the account rules of preserved thinking.